Archivists at a regional TV station run an agent that tags old footage, and it goes quiet for long stretches. The developer wants to nudge it to report in but worries that the interruptions will make the tagging worse.

For Claude Sonnet 5.5, the effect is known under two conditions: effort, the control for how much the model thinks, is at `high`, and the model has a tool for messaging the user. In that setup, a reminder from the harness (the code running the tool loop) brings more frequent updates and shortens the longest silences, with no measurable change in task quality. It is sent as a turn-scoped system message (in beta):

```text
The user hasn't heard from you in a while: say in a few words what you're doing, then continue.
```

Stop after two or three reminders if the silence continues.